Claude often asks Lena's travel-planning agent for several lookups in one reply. She has to decide how to package the answers and how her loop should recognize that the work is done.

The Python agent loop in the Claude Cookbook context engineering notebook appends the assistant message first. It then appends a single `user` message whose content is a list of `tool_result` blocks, one per tool call, each tied to its call through `tool_use_id`:

```python
messages.append({"role": "assistant", "content": serialized})
if not tool_calls:
    break

tool_results = []
for call in tool_calls:
    result = execute_research_tool(call["name"], call["input"], notes)
    tool_results.append(
        {"type": "tool_result", "tool_use_id": call["id"], "content": result}
    )
messages.append({"role": "user", "content": tool_results})
```

`tool_calls` holds the response's `tool_use` blocks, and `execute_research_tool` runs one tool. The loop ends when a response has no `tool_use` blocks, which marks the final answer, or when `max_turns` is reached (12 by default).